# How to get Claude for M365 spend figures for chargeback

Chargeback is the practice of billing a shared cost back to the internal teams that incurred it. For Claude for M365 (Claude for Excel, PowerPoint, Word, and Outlook), the data for this work comes from CSV exports in the Claude admin console.

**1. Check how users sign in.** The exports apply when people sign in to the Office add-ins with their Claude accounts directly. They are not the spend record for a deployment that connects through a third-party platform such as Amazon Bedrock, Google Cloud Vertex AI, Microsoft Foundry, or an LLM gateway.

**2. Go to the usage analytics dashboard.** It is part of the admin console, and it offers exports of Team and Enterprise plan usage.

**3. Generate and download the CSV report.** The support.claude.com article "View usage analytics for Team and Enterprise plans" gives the individual steps.

**4. Read the two spend breakdowns.** An export includes per-seat spend and per-surface spend. The first ties cost to seats on the plan, and the second ties cost to the surface, the place where Claude was used.

**5. Allocate and reconcile.** Because the file splits spend by seat and by surface, it suits chargeback as well as financial reconciliation, the check that recorded costs agree with the finance team's books. To bill a department, for example, an analyst can match seats to the company's own staff list and total the spend for each group.